Teams paying $8 USD per million input tokens and $40 USD per million output tokens for fast Claude Opus 5.5 requests will pay twice those rates after moving to Claude Fable 5.2: $16 USD and $80 USD on the Claude API. Claude Mythos 5.2 has the same $16 and $80 rates there. For Messages API requests on the Claude API, the setting that selects this fast mode is `speed: "fast"`.